Stopping `rm -rf` or a force push before it runs, checking a file path so that a write does not accidentally overwrite something, cutting prompt fatigue by approving safe and repetitive operations, and adding project-specific defaults to a tool's inputs all require acting before a tool executes. For these four jobs in Claude Code, Anthropic's hooks article (December 11, 2025) points to PreToolUse, the hook event that fires once Claude has chosen a tool but has not yet run it.